Marco is building a transcript view that greys out any text the user didn't write themselves. He plans to treat one flag as a clean yes-or-no answer to "did the person type this?"

That flag is `added_as_context`, found on text blocks returned by Get chat messages in the Claude Compliance API (`GET /v1/compliance/apps/chats/{claude_chat_id}/messages`). It is true when the block was added to a human message as context for the assistant, meaning the user did not type it in the message box. The reverse does not hold: false does not mean that the user typed the text.

The field is always false in three cases: on the last text block of a message, on assistant messages, and on messages sent before 2026-10-09. Marco can grey out blocks where it is true, but he should not label the rest "typed by user".